A developer named Tomás has built a desktop tool that shows each step his coding agent takes. Some skills get sent off to work separately from the main conversation, and his interface can't tell those from the others, so it draws them all the same way.

Tomás is using the Claude Agent SDK for TypeScript, where a skill call's result is described by `SkillToolOutput`. In version 0.3.218, `SkillToolOutput` began reporting `background: true` when a forked skill was dispatched as a detached background agent. On that version or later, his tool can check the `background` field on the skill's output. When it is `true`, the interface can label the step as handed off to a background agent instead of presenting it as an ordinary skill call.